A technical director at a small studio is planning a virtual showroom built in Unreal, and visitors should be able to enter a live video call from inside the scene. Before assigning tasks, she wants to know which stages the work passes through and in what order.

The Unreal Lifecycle Workflow document answers this. It belongs to the Meeting SDK skill of the Zoom plugin (`partner-built/zoom-plugin`) in Anthropic's `knowledge-work-plugins` GitHub repository, a Claude plugin for planning, building and debugging Zoom integrations. Its core sequence for a Zoom Meeting SDK integration in Unreal has five steps:

1. Plugin/wrapper initialization at Unreal project startup.
2. SDK init and auth sequence, on the JWT/signature path.
3. The join/start flow.
4. In-meeting event handling through wrapper event interfaces.
5. Cleanup and session/resource release.

She can assign one block of work to each step and keep them in that order.